**More subagents means faster results, right? So Claude Opus 5 launching lots of them should be good news.**

Only for the right kind of work. A subagent is a helper agent that the main model hands part of a job to, and Claude Opus 5 reaches for them more readily than prior models did. That pays off when the work splits into sizeable tracks that are genuinely independent. On small tasks the effect reverses: cost and time both multiply. If your harness supports subagents, you have two controls. You can tell the model explicitly which scenarios justify delegating, or you can set deterministic caps on the number of agents that may be launched.